A developer allowed six rounds for improving a Claude-based warehouse dispatch assistant. After round five the score is still rising, and a promising prompt idea has not been tested. He had assumed the process would halt at six regardless.

In the Claude API skill's hill-climbing workflow (`/claude-api hillclimb`), which repeats a cycle of running an eval, changing the app and rerunning, the budget is a guide rather than a wall. When the budget nears its end with the score still climbing or an obvious idea untried, the workflow says so and offers to extend instead of stopping cold. How many rounds to run remains the developer's call.

Stopping makes sense when no metric has obvious room left. The alternative is to report the best variant so far and ask him how to proceed.